**A server error means the write didn't happen, right? Our unattended plugin publisher is built on that idea.**

That assumption doesn't hold for `POST /v1/organizations/plugins` in the Claude Enterprise Plugins API. A `5xx` response can come back even though the plugin was created. On top of that, the SDK can send a failed upload again by itself, so one call in your code may amount to more than one attempt. Split the handling in two. A `503` with `registration_pending` means the plugin was definitely created, and the create must not be resent. For any other `5xx`, the plugin might exist, so have the publisher find out whether the upload was stored before it does anything else.